**I assumed only full members could edit what Claude remembers in a Slack channel. Can our freelancer really change the notes?**

They can, if the guest setting (**How should Claude work in channels with guests**) is **Channel only**. In Claude Tag, while a Slack guest is present under that value, Claude's memory shrinks to the channel's own notes, and it can neither read nor save workspace notes.

Those channel notes are open to everyone Claude answers. Your freelancer, as a guest, can ask Claude to read the notes, repeat what they say, or change them, and Claude can do so. Treat the notes as visible to guests. **Channel only** applies where the **New** Claude Tag version answers; a scope on **Legacy (disabled)** treats guest channels as **Restrict**.